**Where extended thinking is stable**

Extended thinking, Claude's deprecated setting for a fixed `budget_tokens` thinking budget on supported earlier models, has stable status on each of these platforms:

- Claude API
- Claude Platform on AWS
- Amazon Bedrock
- Amazon Bedrock (bedrock-runtime)
- Microsoft Foundry
- Claude Models on Google Cloud (Anthropic managed)
- Claude Models on Google Cloud (Google managed)